**Can I rely on the Spend Limits API's spend figure for exact accounting?**

*We're a Claude Enterprise org. My integer parser choked on "41280.125", and once a busy user showed "0". What's going on?*

Both values are expected. `period_to_date_spend` is what the member has accrued since the current `period` (the monthly window) began. It is a string in minor currency units, cents for USD, and it can include a fractional part such as `"41280.125"`, so parse it as a decimal.

The `"0"` can appear when the spend reading is temporarily unavailable, so it doesn't prove that the member spent nothing. Treat this Claude Enterprise Spend Limits API field as informational, not transactional. For per-user and time-bucketed usage and cost reporting, look at the Analytics APIs or the Usage and Cost Analytics API.